The dispatcher, which manages sandboxes in self-hosted Claude Managed Agents, has an environment key that might be newer than the database backup you are restoring. Environment keys created after a backup are gone from the restored database. On Kubernetes, check the dispatcher's key if this command fails although the servers are ready:

```bash
helm upgrade cma-server kubernetes/server/chart --namespace cma-server -f cma-server-values.yaml --wait
```